Before committing to a permanent change, the developer of a gardening-advice app wants a pass-or-fail check on the cloud encryption key he has just registered with Claude Platform, with a reason if it fails.

The Admin API's validate call for a customer-managed encryption key (CMEK) provides that. It takes the external key ID returned at creation and needs an `org:admin` access token. In the Python SDK:

```python
import anthropic

client = anthropic.Anthropic()

validation = client.organization.external_keys.validate("ekey_<id>")
if validation.status == "failure":
    print(validation.error)
```

A successful response is:

```json
{ "type": "external_key_validation", "status": "success", "error": null }
```

When `status` is `failure`, the `error` field says why. Validation comes between creating the external key and attaching it to a workspace, and attaching can't be undone. Claude Enterprise, Claude Platform on AWS, and Claude Models on Google Cloud (Anthropic managed) use their own CMEK steps.